Dmitri keeps his shell and editor settings in a dotfile manager, which links them into place. He asked Claude Code to adjust a config file, disliked the result, and ran `/rewind`. The warning `Restored the code, but skipped N files` came back, and the config file still holds the edit.

A `/rewind` code restore skips a tracked path that is or became a link instead of writing or deleting through it. What Dmitri does next depends on who made the link.

If the path is or goes through a link he created, as a dotfile manager or pnpm does, he undoes the change another way: he asks Claude to reverse its edits, or he edits the file himself. That covers his config file.

If a skipped path involves a link that he didn't create, he inspects the path before trusting its contents.